Dmitri, who builds firmware tooling, sometimes opens a second interactive Claude Code conversation from within one that is already running. On an older machine in the lab, those inner conversations are never there when he goes looking for them afterward.

The version explains it. Before v2.1.337, Claude Code didn't save an interactive session that was started inside another one. If the lab machine runs an earlier version, the missing inner sessions are the expected result.

On v2.1.337 or later, one case can still leave an inner session unsaved: starting it inside a session that has saving turned off, such as a `claude -p --no-session-persistence` run. The new session can then show `Transcript saving is off — inherited CLAUDE_CODE_CHILD_SESSION marker`. Dmitri can enter `/export` to keep a copy, and start his next session from the shell with `CLAUDE_CODE_FORCE_SESSION_PERSISTENCE=1` set.